Mei manages developer tooling for a game studio that has standardized on Opus 4.8 and Sonnet 4.6. Claude Code on Google Cloud's Agent Platform (formerly Vertex AI) tests model access at startup and falls back to another model when the default is unavailable. She wants both steps confined to her two choices.

The setting for this is `enforceAvailableModels`, placed in managed settings together with an `availableModels` list. It needs Claude Code v2.1.287 or later.

```json
{
  "availableModels": ["claude-opus-4-8", "claude-sonnet-4-6"],
  "enforceAvailableModels": true
}
```

With this in place, the startup checks and their fallback are limited to models that the list permits. Each entry is compared with the model ID that the checks would send to Agent Platform, so Mei writes the list using those IDs.